Tool search helps Claude choose correctly, in addition to saving context. Claude's ability to select the right tool declines once more than 30–50 tools are available. On Claude Platform, the tool search tool lets Claude 4.5 and later models load a small, focused set of relevant tools on demand and choose among those, so selection accuracy remains high even when the full catalog contains thousands of tools.